**Planning a Deliverable with the Bluefish Plugin for Claude: A Decision Guide**

Bluefish is a Claude marketplace plugin that supplies Bluefish data for AI marketing decisions. A marketing team planning work with it has two choices to settle, both drawn from the options in the plugin's marketplace listing.

**Choice one: the deliverable.** The listing says that Bluefish data can be used in Claude to build content briefs, campaign recommendations and executive reports. A team preparing guidance for writers would pick a content brief. One deciding what to run next would pick campaign recommendations. One updating leadership would pick an executive report.

**Choice two: the benchmark.** According to the listing, the work can be benchmarked by channel, by product line or by audience. A team might, for example, ask Claude for an executive report benchmarked by product line, or for a content brief benchmarked by audience.

**The tools available.** Whichever combination a team selects, the plugin provides the same set of ten tools:

1. `ai_citations`
2. `ai_sources`
3. `brand_positioning_scores`
4. `brand_safety_scores`
5. `explain_concepts`
6. `get_brand_account_config`
7. `list_accounts`
8. `list_job_dates`
9. `search_concepts`
10. `search_responses`

**The input to the deliverable.** The listing calls the underlying material a "signal": the explanation of why a brand's visibility, favorability and accuracy moved, which sources drove the change and where competitors are gaining. Briefs, recommendations and reports are built from that signal.